The owner of a policy, given the exact line showing a rejection, is the right person to receive an incident in which deploys halt across the whole fleet although the deploy system looks fine. This routing applies when an org-wide admission or policy change landed in the same window. An enforcement layer, which fails closed, has then usually begun refusing deploys it previously let through, and the admission log names the policy involved. The pattern is documented in `deploy-rollout.md`, the fictional worked triage reference in Anthropic's On-Call Kit.